Inference hooks gained File checks on December 4, 2026, as a beta for Claude Enterprise organizations. The feature gives the organization's AI security server an allow-or-deny decision on files that members upload on claude.ai, and that decision comes before the files are stored. Coverage is partial: File checks apply to some of the uploaded files, not to every one.